An unfamiliar UUID in an interrupt receipt isn't an error: it can come from something the client never sent, such as a session-scoped scheduled task trigger, and the client should skip it. An empty list isn't a guarantee of quiet either, since the receipt leaves out messages enqueued without a UUID and messages addressed to a subagent, covering the main thread only. In the TypeScript Agent SDK, where receipts need Claude Code v2.1.205 or later, these limits apply equally to both arrays of `SDKControlInterruptResponse`: `still_queued` and `cancelled`.